Before sending long contract drafts to Claude, a legal-tech engineer estimates their size by dividing the character count by a number she guessed. The estimates drift from document to document, and she would rather have the API do the measuring.

The Anthropic Python SDK has a method for counting tokens on the Messages resource. `client.messages.count_tokens(**params)` calls `POST /v1/messages/count_tokens` and returns a `MessageTokensCount`. It is a separate method with its own endpoint, distinct from `client.messages.create(**params)`, which posts to `/v1/messages` and returns a `Message`.

```python
def measure(client, params):
    count = client.messages.count_tokens(**params)
    return count  # a MessageTokensCount
```

The `client` variable is the SDK's client object, and `params` holds the keyword arguments for the request. She can drop her character arithmetic and use the returned `MessageTokensCount` in its place.